Developers who want to write their own language wrapper around the Zoom Meeting or Video SDK, or put a graphical interface on top of one of those SDKs, have a dedicated reference in the partner-built Zoom plugin for Claude. That plugin lives in Anthropic's knowledge-work-plugins GitHub repository, and the reference is the use-case guide at `skills/general/use-cases/sdk-wrappers-gui.md`, titled "SDK Wrappers and GUI Integration".